For a data-cleaning tool, a freelancer wants his Claude agent to work somewhere in the cloud where it may use package managers but has restricted network access. In Claude Managed Agents (beta `managed-agents-2026-04-01`), that place is an environment, which a session later references through `environment_id`. He creates one over cURL with `POST https://api.anthropic.com/v1/environments`, sending a `name` and a `config`:

```bash
curl -X POST https://api.anthropic.com/v1/environments \
  -H "Content-Type: application/json" \
  -H "x-api-key: $ANTHROPIC_API_KEY" \
  -H "anthropic-version: 2026-10-21" \
  -H "anthropic-beta: managed-agents-2026-04-01" \
  -d '{
    "name": "my-dev-env",
    "config": {
      "type": "cloud",
      "networking": { "type": "limited", "allow_package_managers": true, "allow_mcp_servers": true }
    }
  }'
```

Inside `config`, `"type": "cloud"` selects a cloud environment. The nested `networking` object sets `"type": "limited"` and turns on two allowances, `allow_package_managers` and `allow_mcp_servers`.